**A Short Glossary for New Users of `ant`**

`ant` is the command-line tool for the Claude API. These five terms come up in almost every conversation about it.

**Resource and action.** The two parts that open a command, in that order: `ant <resource>[:<subresource>] <action> [flags]`. In `ant models list`, `models` is the resource and `list` is the action. A colon joins a nested resource to its parent, as in `ant beta:sessions:events list --session-id session_01...`. Running `ant --help` shows every resource, and adding `--help` to a subcommand shows the flags that it accepts.

**Explorer.** A terminal interface for folding and searching large responses. The arrow keys open and close nodes, `/` starts a search, and `q` leaves. List and retrieve commands start it on their own when attached to a terminal, and `ant models list --format explore` asks for it by name.

**Transform.** A GJSON path, meaning an expression that selects or rearranges parts of a JSON value, passed with `--transform` and applied before anything prints. On list commands it is evaluated once per item and ignores the pagination envelope that wraps the items, except under `--format raw`. Error responses have their own pair of flags, `--transform-error` and `--format-error`.

**Raw output.** The effect of `-r` or `--raw-output`, which prints string results with no surrounding quotes, as `jq -r` does.

**Profile.** A named configuration chosen for a single command with `--profile`. In the latest version of `ant`, a profile selected this way outranks both `ANTHROPIC_API_KEY` and `ANTHROPIC_AUTH_TOKEN`.